A developer maintains a tutoring app on Claude Fable 5.1 and suspects that long sessions lose the model's earlier reasoning. She wants to investigate on a bare build machine, where installing packages is a chore and build logs are visible to the whole team.

On models with preserved thinking, each `thinking` block carries a signature tied to the conversation that produced it, and editing earlier content invalidates the block. The `/claude-api preserved-thinking-migration` workflow ships two scripts for finding such edits, `prefix_diff.py` and `drop_block_probe.py`, both under `shared/preserved-thinking-migration/`. They are dependency-free Python 3, so she installs no packages. Credentials are required only for the probe's live modes, and neither script prints them. She runs the scripts from her project directory, with the skill's base directory prefixed to each script path, so that relative paths to her captured requests resolve inside the project.